**Telemetry destinations in the Anthropic PHP SDK, version 1.22.0**

Telemetry destinations gained support outside beta in version 1.22.0 of the Anthropic PHP SDK, released on 2026-12-16. The beta telemetry destinations resource changed in the same release. Its deprecated fields were removed, it stopped sending a beta value by default, and it took on the same fields as the generally available API.